After obtaining fresh OAuth tokens for a user's MCP server, you can write them over the old ones without replacing the stored credential. In Claude Managed Agents (beta), build an `auth` object with `type` set to `mcp_oauth`, put `access_token` and `expires_at` at its top level, and nest `refresh_token` under `refresh`. Send it with the IDs of the credential and of its vault (the user's credential collection) to the Python SDK's `client.beta.vaults.credentials.update`:

```python
client.beta.vaults.credentials.update(
    credential.id,
    vault_id=vault.id,
    auth={
        "type": "mcp_oauth",
        "access_token": "xoxp-new-...",
        "expires_at": "2099-12-31T23:59:59Z",
        "refresh": {"refresh_token": "xoxe-1-new-..."},
    },
)
```